**One request per document, or can they all go together?**

*Using the Anthropic Python SDK, I have two retrieved pages and one question, and I want cited answers.*

A single `client.messages.create` call is enough. Import `SearchResultBlockParam` and `TextBlockParam` from `anthropic.types`, build one search result per page, and finish the same user message with a text block holding the question.

```python
from anthropic.types import TextBlockParam, SearchResultBlockParam

client = Anthropic()

response = client.messages.create(
    model="claude-opus-5-6",
    max_tokens=1024,
    messages=[
        {
            "role": "user",
            "content": [
                SearchResultBlockParam(
                    type="search_result",
                    source="https://docs.company.com/quickstart",
                    title="Getting Started Guide",
                    content=[TextBlockParam(type="text", text="Sign up, then install our SDK.")],
                    citations={"enabled": True},
                ),
                SearchResultBlockParam(
                    type="search_result",
                    source="https://docs.company.com/api-reference",
                    title="API Reference - Authentication",
                    content=[TextBlockParam(type="text", text="Keys can be generated from the dashboard.")],
                    citations={"enabled": True},
                ),
                TextBlockParam(type="text", text="How do I get set up?"),
            ],
        }
    ],
)
```

Keep `citations={"enabled": True}` on every result, since citations are disabled by default and all search results in a request must use the same setting.